**Briefing: Anthropic's overnight mid-market account scoring with Claude Cowork**

**Who ran it.** Travis Bryant, Head of US Mid-Market GTM at Anthropic, reported the project in his claude.com article "How an Anthropic sales leader uses Claude Cowork to run a 4,000-account book". The 4,000 accounts he is responsible for are divided between mid-market tech, meaning companies past the startup stage but short of large-enterprise size, and industries, a group that spans financial services, healthcare, retail, manufacturing and everything else outside tech.

**Why it was needed.** Every account in the book needs a propensity score each fiscal year, so that the account executive (AE) assigned to it can prioritize the territory. Bryant calls this scoring of the whole mid-market segment the biggest project he has run through Claude Cowork.

**What it replaced.** According to Bryant, comparable work in his previous companies and roles took hundreds of hours across RevOps, FP&A and marketing. He says he finished it in one night.

**How the run worked.** Claude Cowork went through the 4,000-account list overnight and handled each account individually. Its inputs were deep web research, Salesforce data and BigQuery data. Each dimension of the scoring rubric received a numerical score along with a written rationale.

**What AEs received.** Bryant next asked Claude Cowork to build an interactive dashboard from the results. An AE clicks the pie slice for their territory and sees the accounts ranked by score, with the rationale for each dimension. Hovering over an account brings up potential use cases and comparable case studies for prospecting. Bryant says the dashboard "turned the scores from a data exercise into a working sales tool."